**Q: Renaming a public name in anthropic-sdk-typescript: what happens to the old one?**

That depends on whether it was ever released. Under the deprecation rules in the repository's CLAUDE.md contributor file, a rename or removal keeps the old name as a deprecated alias, and the deprecation names the replacement. The repository has an example: `toolUseBlock` is kept as a `@deprecated` alias for `toolUse`. Something that was never released is simply renamed, with no deprecated alias. Changes in behavior follow a parallel rule. One that users could depend on waits for a deprecation cycle or for the next breaking release, which the file defines as a major version, or a minor one below 1.0.